Three weeks after launching an agent for his bike-rental shop, Tomasz has lost track of it. He cannot recall the exact command for checking in and wonders whether plain words will do.

They will, because the `wrap-up` skill in the GitHub repository anthropics/launch-your-agent lists ordinary phrases among its triggers. This Claude Code skill closes out or revisits a Claude Managed Agent build, and its description says to use it when the founder says "/wrap-up", "wrap up", "close it out" or "where do things stand with my agent". It is also meant for the end of a `/launch-your-agent` build, the companion skill that interviews the founder and launches the agent. Tomasz can start Claude Code in the repository folder and ask "where do things stand with my agent" to get the same review that ends a fresh build.